**Q: What signal in a Claude Messages API response tells me it's my turn to run something?**

Look at `stop_reason`. When Claude calls a client tool (a tool that runs in your application, whether you defined it or Anthropic defined its schema, as with `bash`), the response has `stop_reason: "tool_use"`.

Alongside that value, the content holds one or more `tool_use` blocks, each naming a tool and its arguments. Take "one or more" seriously, because a single response can call several tools at once. From there the work is yours: your code performs the requested operation and sends the outcome back to Claude as a `tool_result` block in a follow-up request. Claude can then use that result to reply to the user.